**From a first handshake to an automated check of an MCP server**

A developer building a Model Context Protocol (MCP) server needs to learn whether it runs, find where its tools misbehave, and then turn those discoveries into automated checks. The order that works well in practice is a quick command-line check first, interactive exploration in a browser second, edge-case testing third, and a CI (continuous integration) assertion written with the command line last. This sequence is the development workflow recommended for the MCP Inspector, whose CLI covers the opening and closing steps and whose web client covers exploration.